A massive rise in productivity, expected especially from the next few models, was the reason Ramp was preparing its verification loops, above all CI and CD. CTO Rahul Sengottuvelu gave this explanation when Boris Cherny asked on Office Hours what Ramp thinks about as it scales agents. He also described an ongoing search for problems that offer an upside and whose worst case, such as buggy code, is guaranteed to be extremely constrained. Ramp was finding more such problems and using agents on them.